**Q: I already inject system messages with instructions in the middle of my Claude conversations. What happens if I put an effort-only one right beside such a message?**

Both messages then have to follow the placement rules for mid-conversation system messages. An effort-only message belongs to per-message effort, a beta feature of the Claude API enabled with the `mid-conversation-output-config-2026-07-01` header. It has empty content and carries only a new effort level:

```json
{"role": "system", "content": [], "output_config": {"effort": "low"}}
```

When that message is adjacent to a `system` message that does have content, the rules cover the pair. Having empty content does not exempt the effort-only message in that position, so check the placement of both.